hook-development, a skill in Anthropic's plugin-dev toolkit for Claude Code plugins, comes with a core SKILL.md of 1,619 words. It adds three example hook scripts (validate-write, validate-bash and load-context), three reference docs (patterns, migration and advanced techniques) and three utility scripts (`validate-hook-schema.sh`, `test-hook.sh` and `hook-linter.sh`). Its trigger phrases include "create a hook", "add a PreToolUse hook", "implement prompt-based hooks" and "block dangerous commands".